A robotics firm posts a chat message whenever a new plugin appears. The bot announces uploads but misses plugins that arrive from the firm's connected Git repository.

The bot watches only `claude_plugin_created` on the Compliance API Activity Feed of its Claude Enterprise organization. That event fires when a plugin is created by an upload, through the Plugins API or in claude.ai, or by an accepted request to publish. A plugin created by a Git synchronization does not emit it.

The bot should also follow `claude_plugin_version_created`, which fires when a version is stored and is the only event a Git-created plugin emits. Versions stored by a Git synchronization are attributed to a `system_actor`, whereas writes by an API key carry an `api_actor`, so the actor helps the bot label where a version came from.